**Picking up an unfinished Claude Code goal**

If a session ends while Claude is still working toward a `/goal` completion condition, the condition isn't lost. It returns when you reopen that session, although its elapsed-time timer and its count of turns start over. The routes that bring it back are the session picker and the `--resume` and `--continue` flags. One version limit applies: v2.1.239 is the earliest Claude Code release that restores a goal from the `claude --resume` picker.